**`onJoinSpeed`, `onVbStatusChange`, `onFocusModeStatusChange`, `onPictureInPicture`, `onClaimStatus`**

These five names are events in the Zoom Meeting SDK Web Client View, all registered with `ZoomMtg.inMeetingServiceListener` (`ZoomMtg` is the Client View's global API object). `onJoinSpeed` delivers join metrics, and `onVbStatusChange` delivers virtual background status. `onFocusModeStatusChange` covers focus mode, `onPictureInPicture` covers picture-in-picture (PiP) status, and `onClaimStatus` covers host claim status.

```javascript
ZoomMtg.inMeetingServiceListener('onJoinSpeed', (data) => {
  console.log('Join metrics:', data);
});

ZoomMtg.inMeetingServiceListener('onVbStatusChange', (data) => {
  console.log('Virtual background status:', data);
});

ZoomMtg.inMeetingServiceListener('onFocusModeStatusChange', (data) => {
  console.log('Focus mode:', data);
});
```